**Our HTTP client instrumentation already adds trace headers. Do I have to disable Anthropic SDK tracing completely to stop it adding them too?**

You can keep the spans and drop only the headers. The Anthropic SDK's OpenTelemetry `propagation` option controls whether trace context and baggage headers go out with requests. It is on by default. Turn it off, for example with `ANTHROPIC_OPEN_TELEMETRY_PROPAGATION=false`, and the SDK stops sending those headers while continuing to emit spans, which fits your setup. In code the name is `propagation`, except in Go (`option.WithOpenTelemetryPropagation()`) and Rust (`OpenTelemetry::propagation()`). Every Anthropic SDK offers this option apart from C#.